`Claude Code couldn't read your claude.ai connectors` stops `claude mcp add --web`, the Claude Code command that adds a remote MCP server to your claude.ai account as a connector. Four things need checking: a claude.ai login is active, connectors aren't turned off, `CLAUDE_CODE_SAFE_MODE` isn't set, and your network allows claude.ai. A different message, `Claude Code couldn't reach claude.ai`, calls for another attempt first, followed by a look at your network connection if the failures continue.